**Cleaning up an inherited prompt template for Claude Haiku 5.5**

An old template for a product-tagging job carries four habits. The job now targets Claude Haiku 5.5 on Claude API version `2026-10-21`, where leaving out the `thinking` field gives adaptive thinking. Work through the habits in order.

1. **Delete the sampling fields.** The template sets `temperature` to 0. Under `2026-10-21`, no model accepts `temperature`, `top_p` or `top_k`, and any one of them brings a 400 error.

2. **Drop the prefill.** The template ends with an `assistant` message containing an opening brace. Claude 4.6 and later models, Haiku 5.5 included, reject prefill, and so does Claude Mythos Preview. On other models, such as Claude Haiku 4.5, the API serves a prefilled request but turns thinking off for it.

3. **Ask for JSON with `output_config.format`.** This field works with thinking. The text block contains the JSON and nothing else, and Claude does its working out in thinking.

4. **Keep `stop_sequences` if you still need them.** Matching happens only outside thinking. Claude can write the sequence while it thinks without ending the response.

One more line deserves a look. The template turns on thinking block clearing in `context_management`. That is fine while thinking is on. Claude Haiku 5.5 also lets you switch thinking off at `high` effort or lower:

```json
{
  "model": "claude-haiku-5-5",
  "thinking": {"type": "disabled"},
  "output_config": {"effort": "low"}
}
```

If a cheaper variant of the job sends this, remove thinking block clearing from that variant, because clearing with thinking off returns a 400 error.